`claude-opus-4-8` is where Anthropic points developers whose model was deprecated on June 5, 2026. The window for migrating closed on August 5, 2026, when that model was retired on the Claude API and requests to it started to fail. The model in question is Claude Opus 4.1, ID `claude-opus-4-1-20250805`. To find leftover calls to an old model, a developer can open the Usage page in Claude Console, click **Export**, and read the CSV, which breaks usage down by API key and model.